For a dry run, a trivia-game developer wants to link a throwaway Google Cloud Storage bucket to a test workspace on Claude Platform and then erase every trace of it on Anthropic's side.

The last step won't work. The feature is customer-owned storage, part of Enterprise Frontier Safeguards (beta), and Anthropic's record of the bucket is called an External Storage. That record can be deleted only if no workspace has ever used it. Once a workspace has, the status remains `active` or `draining`, and detaching the last workspace doesn't change that. An Admin API delete then fails with `error.details.error_code` set to `external_storage_in_use`, and the next step is to contact the Anthropic account team.

A dry run that must stay removable should stop before attaching. A never-used record with the status `pending_configuration` or `available` is deleted at once.